`invoke_model` is the Boto3 (AWS SDK for Python) method that calls Claude directly on Amazon Bedrock, on a client created with `service_name="bedrock-runtime"`. It takes a JSON string as `body` and the model as a separate `modelId` argument. The body holds `max_tokens`, `messages` and `anthropic_version`.

```python
import boto3
import json

bedrock = boto3.client(service_name="bedrock-runtime")
body = json.dumps(
    {
        "max_tokens": 256,
        "messages": [{"role": "user", "content": "Hello, world"}],
        "anthropic_version": "bedrock-2023-05-31",
    }
)

response = bedrock.invoke_model(
    body=body, modelId="global.anthropic.claude-opus-5-6"
)

response_body = json.loads(response.get("body").read())
print(response_body.get("content"))
```

Claude Opus 5.6 is a Covered Model, so confirm that you meet its data retention requirement before calling it.